`fetch_jwt_svid` is a short Python token provider, a function that gets the JWT-SVID (identity token) from the Idira Secure Workload Access (SWA) Agent for the Anthropic SDK. It uses the third-party `spiffe` package:

```python
from spiffe import JwtSource  # pip install spiffe

AUDIENCE = "https://api.anthropic.com"

jwt_source = JwtSource()


def fetch_jwt_svid() -> str:
    svid = jwt_source.fetch_svid(audience={AUDIENCE})
    return svid.token
```

`JwtSource()` connects to the socket named in `SPIFFE_ENDPOINT_SOCKET`. The braces around `AUDIENCE` matter, because `audience` takes a set of strings. The function returns `svid.token`.